**The `lifecycle` field in the Claude Models API**

`lifecycle` is the field that gives a model's current stage in the Claude Models API, and it has three values. `active`, the default, means the model is available for use, open to new adopters and not scheduled for retirement. `deprecated` means it remains callable for organizations with existing access but is headed for retirement and closed to new adopters. `retired` means it is no longer available and inference requests naming it fail, though it stays in the catalogue as the historical record of its retirement.